**Securing the path in `sshClientPath`**

`sshClientPath` tells Claude Desktop on 3P which OpenSSH `ssh` program to run for SSH sessions in Code, and it should point to a location that users cannot write to. Anyone able to replace the program at that path can see SSH passwords. The same person can also get around `sshClientPath` itself and `sshHostAllowlist`, the key that turns on SSH sessions for a list of hosts.